# Troubleshooting: an attached file is missing from a Claude Code conversation

**Symptom A: you `@`-mentioned a file and nothing from it appears.**

Check your `Read` deny rules first. Claude Code applies them to attachments, testing both the path you named and the file it resolves to through any symlink, and it omits an attachment that matches. A refused `@`-mentioned file leaves nothing in the conversation. If you mentioned a directory, its listing drops the names that a rule covers.

The same rules can explain other gaps:

- an image whose path you pasted or dragged into the prompt in the terminal
- a file that Claude Code re-reads after it changes on disk
- the selection and open-file context that a connected IDE shares with a terminal session, where coverage is best-effort

If no deny rule matches, see whether `permissions.blockReadsOutsideWorkingDirectories` is on or the session is running with `--restricted`. Each of them also excludes these attachments when they come from a path where that setting or flag refuses Claude's file reads.

**Symptom B: this line appears where the file should be.**

```text
Referenced <path> (not read: could not be examined)
```

Claude Code was unable to determine where the `@`-mentioned path leads. Symlinks that form a loop are one cause. Claude is then told to read the path with its file tools, and two outcomes are possible:

- When Claude Code merely ran out of time examining the path, that read can succeed.
- When the path's symlinks don't resolve, that read is refused as well. Repair the link on disk, or `@`-mention the file using a path that does resolve.